**We run several repositories and I look after our review setup. Which part of the Qodo Standards plugin deals with configuring reviews, as opposed to fetching rules?**

That is `qodo-manage-standards`, one of the two skills in the Qodo Standards plugin in the Claude marketplace. According to its description, it discovers, configures and manages Qodo Review Standards, and it does so using managed tools through MCP or the CLI. The uses listed for it include setting up a skills/plugin repository for reviews and mapping review skills to target repositories, and the second of those fits a setup with several repositories. Retrieving and applying Qodo coding rules is the job of the plugin's other skill, `qodo-get-rules`.